**Q: We want to release our internal tool under MIT, but it has some GPL code embedded in it. What would the ip-legal `/oss-review` skill say?**

A: It would say MIT isn't available for that release. When a team is preparing its own code for open-sourcing, the `/oss-review` skill in Anthropic's claude-for-legal ip-legal plugin runs an outbound check. That check confirms that the chosen outbound license, the one you plan to publish under, is compatible with the license of every embedded dependency. The skill uses your situation as its example: you cannot release under MIT if you've embedded GPL code, because the combined work must be GPL. The result appears in the memo's outbound check section as a draft for attorney review.